Claude Fable 5.2's per-task costs on DeepResearch Bench II are reported over the 46 research tasks it ran before its release: $1.49 USD at `low` effort, $2.16 USD at `medium`, and $4.82 USD at `high`. For a like-for-like view, Anthropic also priced the other settings on those 46 tasks. Claude Sonnet 5.5 at `high` cost $1.13 USD, Claude Opus 5.5 at `medium` cost $1.69 USD, and Claude Fable 5.1 cost $3.85, $4.82, and $6.18 USD at `low`, `medium`, and `high`. All figures cover model tokens only, at list prices.